**Q: Options trader here. What does the Public Holdings connector give Claude for chains, expirations and greeks?**

Four tools carry `option` in their names: `get_option_chain`, `get_option_expirations`, `get_option_greek` and `get_option_greeks`. The last two differ by a single letter, and both are listed as separate tools, one singular and one plural. Public Holdings also has a tool called `get_strategy_quote`. All five belong to the Public Holdings connector in the Claude marketplace, which brings a Public investment portfolio into Claude and counts options among the asset classes it covers, next to equities, bonds and crypto.